Imani grades student submissions with a script that calls `claude -p` inside each one. Some students have added their own Claude Code automation, custom commands and tool servers, and she wants none of it loaded while grading.

The `--bare` flag fits most of this need:

```bash
claude -p --bare
```

Started this way, Claude Code skips the project's hooks, skills, custom commands, subagents and `.mcp.json` servers. It doesn't shut out everything. The project's `env` block still applies, and so do helpers such as `awsAuthRefresh` in its settings files. With `--bare`, Claude Code also reads `apiKeyHelper` only from `--settings`, so if Imani depends on that helper, she has to supply it through that flag. If she doesn't want a submission's settings files read at all, `--setting-sources user` is the option that keeps them out.